Which comes first after a dropped connection: fetching what already happened, or listening for what happens next? A developer on a sports-recap generator fetched history first, then worried about events that the Claude Managed Agents session produced before the listener started.

In the Java SDK, the stream is opened first, inside try-with-resources, and the history is listed within that block. The open stream buffers live events while the listing runs, so they are waiting when the tailing loop begins.

```java
try (var stream = client.beta().sessions().events().streamStreaming(session.id())) {
    // Stream is open and buffering
    for (var past : client.beta().sessions().events().list(session.id()).autoPager()) {
        // record each past event's id
    }
    for (var event : stream) { // needs Java SDK 3.3.0+
        // skip recorded ids, handle the rest
    }
}
```

An event can show up in both the history and the stream, which is why ids are recorded and repeats skipped.